**Why a launcher should not inherit the spawn script's environment**

Copying every variable from a spawn script into a self-hosted Claude Managed Agents (beta) sandbox hands over one credential too many. The sandbox's worker authenticates with the secret issued for its work item, so five names are enough: `ANTHROPIC_SESSION_ID`, `ANTHROPIC_WORK_ID`, `ANTHROPIC_ENVIRONMENT_ID`, `ANTHROPIC_BASE_URL` and `ANTHROPIC_WORK_SECRET`. List them explicitly with `docker run` and with anything that replaces it. The variable this keeps out is `ANTHROPIC_ENVIRONMENT_KEY`, which the poller sets for the script and which gives access to every session in the environment.